**Say one cell can't be calculated by LibreOffice during the xlsx skill's recalc. What happens to the other cells that rely on it?**

Anthropic's xlsx skill (anthropics/skills repository) lists formulas LibreOffice cannot evaluate under `not_computed` in the `recalc.py` output, and it describes the side effects. A sound formula that depends on a listed one, directly or indirectly, reports `#NAME?` too; the skill tells Claude to leave it alone and tell the user. A cell that tests a listed formula, such as `IFERROR(B1,0)`, gets LibreOffice's fallback. In addition, a value that a listed cell kept may be stale. The skill instructs Claude to disclose this to the user.